**What stops an outcome loop in Claude Managed Agents? I'm nervous it'll revise forever.**

The loop is bounded. Once you define an outcome (a statement of what "done" looks like, sent as a `user.define_outcome` event), the Managed Agents harness cycles through iterate, grade and revise. Three things end that cycle. The artifact meets your rubric, the loop reaches `max_iterations`, or the work is interrupted. Work that never satisfies the rubric therefore runs into the cap, which is 3 unless you set it and can be 20 at most. When the cap is hit, grading stops, although the agent may make one final revision before the session goes idle.